**The `claude_project_sync_source_*` activity types**

`claude_project_sync_source_created`, `claude_project_sync_source_deleted` and `claude_project_sync_source_updated` are three activity types in Anthropic's Compliance API (`GET /v1/compliance/activities`) that track the sync sources of a Claude project's knowledge base. The created type means a sync source was connected, the deleted type means one was disconnected, and the updated type means a source's configuration was updated. All three carry `claude_project_id` (the tagged ID of the project), `claude_project_sync_source_id` (the tagged ID of the per-project sync source) and `provider`.